**Q: If Claude Code heads off in the wrong direction or changes way more than I wanted, do I have to scrap everything and start over?**

No, you can steer Claude Code mid-task with a follow-up prompt. When the approach is wrong, say so and state the constraint it missed:

```text
that is not right: the function signature needs to stay backward-compatible. try a different approach
```

When the change is too large, narrow the scope by naming what to keep and asking for the rest to be undone:

```text
that is too much. keep only the changes to the validation logic in src/forms/ and undo your other edits
```

Both prompts are specific: the first names the requirement, and the second names the exact changes worth keeping.